**`notebook_skill_names` in the custom skills cleanup helper**

`notebook_skill_names` is the list that limits what the Python helper `review_and_cleanup_skills` may delete in the Claude Cookbook notebook "Building Custom Skills for Claude". The helper fetches every custom skill in the workspace with the notebook's `list_custom_skills(client)` function, then sorts each one by its `display_name`. Skills whose name is on the list are candidates for deletion. All others go into `other_skills`, which is printed in the report and never deleted.

```python
notebook_skill_names = [
    "Financial Ratio Analyzer",
    "Corporate Brand Guidelines",
    "Financial Modeling Suite",
]
for skill in all_skills:
    if skill["display_name"] in notebook_skill_names:
        notebook_skills.append(skill)
    else:
        other_skills.append(skill)
```